A command that trims and caps a list of agents works inside a script for a film-festival ticketing bot, yet typed by hand it brings up a full-screen browser showing everything. The Anthropic CLI (`ant`) behaves this way at a terminal when no `--format` flag is given: list and retrieve commands open `explore`, an interactive TUI. Before `ant` 2.17.0, `stream` did the same. On lists and streams, `explore` ignores `--transform`, `-r` and `--max-items`, which explains why the developer's flags seemed to do nothing.

On a list, the fix is to pass `--format json`:

```sh
ant beta:agents list --transform '{id,name}' --max-items 10 --format json
```

With the format named explicitly, the TUI stays closed, the GJSON path in `--transform` is applied to each agent, and the cap of 10 results holds.